**The `workspace:manage_tunnels` scope**

`workspace:manage_tunnels` is the scope that an access token must have in order to call any MCP tunnels endpoint on Claude Platform, where MCP tunnels are in research preview. The token is obtained through Workload Identity Federation (WIF) and sent as a bearer token in the `Authorization` header. The requirement covers all endpoints of the Tunnels REST API at `/v1/tunnels`, and Admin API keys are not accepted.